Meter readings at a building-management firm have to be typed into an old desktop program, so a developer lets Claude drive the screen. The firm's shared helper function launches every request in a reply at once, which has worked well for database lookups.

That helper must not handle this job. On the Claude API, execution order for parallel tool calls (multiple `tool_use` blocks in one turn) is normally up to the developer: concurrent, sequential or mixed. The computer use tool and the browser use tool are the exceptions. When one turn contains several of their member tool calls, known as a batch action, the code runs them sequentially in the order given and halts at the first failure. Every skipped call still receives a `tool_result` with `is_error: true`, and each of the two tools defines the exact text to return for skipped calls.